Mehdi, a platform engineer, has been handed a compliance API key and a project ID, and he wants a working terminal command before he writes any real code. What he lacks is the set of headers.

The Claude Compliance API's "Get project details" endpoint lists two headers: `anthropic-version`, a string, and `x-api-key`, an optional string. A working request carries the compliance API key as a Bearer token in the `Authorization` header and sets the version to `2026-10-21`:

```bash
curl https://api.anthropic.com/v1/compliance/apps/projects/$PROJECT_ID \
    -H 'anthropic-version: 2026-10-21' \
    -H "Authorization: Bearer $ANTHROPIC_COMPLIANCE_API_KEY"
```

Before running it, he puts the project's ID (as the projects list endpoint returns it) in `PROJECT_ID` and his key in `ANTHROPIC_COMPLIANCE_API_KEY`. A 200 response is a JSON object describing that project.